The **Retention policy** row in **Organization settings > Claude Tag** shows Owners and Claude Tag admins the saved retention period for Claude Tag sessions, the Enterprise plan setting that deletes inactive sessions in Slack. Its **Edit** button links to the **Retention period for Claude Tag sessions** row in **Data and privacy**. For a Claude Tag admin, that button works only when their role also includes **Privacy**. **Can view** opens the saved period, and **Can manage** lets them change it.